**Q: How does `/wage-hour-qa` know where our company has employees, and what does it do with that?**

The wage-hour-qa skill, in the employment-legal plugin of anthropics/claude-for-legal, tells Claude to begin by loading the jurisdictional footprint, meaning the states and countries where you have employees, from this file:

```
~/.claude/plugins/config/claude-for-legal/employment-legal/CLAUDE.md
```

Claude is then to identify which jurisdiction the question is about and answer under that jurisdiction's rule, with citations. The skill also tells Claude to flag the answer when the question is a close call or when the law on the point is shifting.